Priya builds a calendar integration on top of a Model Context Protocol (MCP) extension and has found a gap in its design. She has been tagging random GitHub contributors in the hope that one of them has a say.

The people she needs are the Extension Maintainers, a role defined by SEP-3392 (Extension Lifecycle), a Final Process SEP created 2026-09-25. An Extension Maintainer is a maintainer of the extension's repository whose name appears in that repository's `MAINTAINERS.md`, a file that `ext-tasks` already keeps. The Core Maintainers appoint them, and they are normally the leads of the associated Working Group or the facilitators of the associated Interest Group. Because every extension MUST have at least one Extension Maintainer, Priya can open `MAINTAINERS.md` in the extension's repository and read who is responsible for it.